**If I push Claude Sonnet 5.5 to verify code changes, will it start running sudo to install things?**

The recommended verification paragraph for Claude Sonnet 5.5's system prompt forbids that. The relevant sentence is:

```text
A syntax-only check, or a check command that failed to start, does not count; if all that is missing is the project's declared dependencies, install them with its own package manager and lockfile (for example, npm install or pip install -r requirements.txt), never through sudo or the system package manager, unless told not to.
```

Installation is limited to dependencies the project declares, done with the project's own package manager and lockfile, and you can tell the model not to install at all. The sentence also rules out two weak checks: validating syntax only, and a check command that never started.